The taint `cma.anthropic.com/sandbox-node=true:NoSchedule` keeps other pods off a Kubernetes node that is reserved for self-hosted Claude Managed Agents sandboxes. It is paired with the label `cma.anthropic.com/sandbox-node=true`. When sandboxes will run under `runc`, the standard container runtime, every sandbox node receives both. Reserving the nodes this way is the first step of the `runc` setup, which requires nodes that run no other workloads.